Every agent turn in a municipal permit-desk assistant opens a new live response, and the Java developer behind it never closes any of them. A colleague asks who is responsible for cleanup. The application is.

In the Claude Java SDK, the beta tool runner executes Claude's tool calls, and `runner.streaming()` provides one `StreamResponse<BetaRawMessageStreamEvent>` per turn. Close each of these after use. A try-with-resources block around the loop variable handles it:

```java
for (StreamResponse<BetaRawMessageStreamEvent> stream : runner.streaming()) {
    try (stream) {
        stream.stream().forEach(event -> IO.println("event: " + event));
    }
}
```

Here `runner` is a `BetaToolRunner` from `client.beta().messages().toolRunner(...)`. The `try` belongs inside the `for` loop because the resource is per turn: a conversation in which Claude checks zoning rules and then answers yields several streams, each closed when its block exits. The inner `stream.stream()` call supplies the events.